**`client.Beta.Messages.New`: needed for MCP, not for these two tool fields**

`client.Beta.Messages.New` is the Go entry point for the Claude API's MCP connector, a beta feature that also takes a value in `Betas`. Two other tool features stay outside it. Programmatic tool calling is configured with `AllowedCallers`, and input examples with `InputExamples`. Both are plain fields on `anthropic.ToolParam`, with no beta namespace and no header.

```go
// MCP connector: beta
Betas: []anthropic.AnthropicBeta{anthropic.AnthropicBetaMCPClient2025_11_20},

// Ordinary anthropic.ToolParam fields: not beta
AllowedCallers: []string{"code_execution_20260120"},
InputExamples:  []map[string]any{{"order_id": "A-1001"}},
```